**After setup: handing the agent its first GitHub task**

Once a Claude Managed Agents (beta) session has a repository mounted and its agent declares the GitHub MCP server, the remaining step is to say what to change. You write the request as ordinary text, wrap it in an event and send it to the session from Python:

```python
events = [
    {
        "type": "user.message",
        "content": [
            {"type": "text",
             "text": "Fix the type error in src/utils.ts, commit it to a new branch, and push it."},
        ],
    },
]
client.beta.sessions.events.send(session.id, events=events)
```

The event is a `user.message`, delivered by `client.beta.sessions.events.send`.